A team that needs to know how long an older Opus integration will keep working can plan around May 28, 2027, the earliest date on which Claude Opus 4.8 could be retired. That date falls one year after the model's May 28, 2026 release. The label "Active (legacy)" applies to it today: the model remains available, although Claude Opus 5.6 is now the current Opus model and the migration target that Anthropic recommends considering.